The maintainer of a small library wants to connect Claude Code to GitHub, but he isn't ready to add an automated workflow or store a secret for it. He asks whether he can do only the first part of the setup.

Since Claude Code 2.1.187, he can. That release improved the `/install-github-app` command so that GitHub Actions workflow setup is optional. A user can install just the GitHub App and skip the workflow and secret steps.

In a Claude Code session he runs:

```
/install-github-app
```

He completes the GitHub App installation and skips the steps for the workflow and the secret. The workflow setup remains part of the command for anyone who does want it.